Ravi teaches an evening course on developer tools. His students have used Claude Code's `/goal` command, where a separate fast model checks a completion condition after every turn, and they ask what the parts of such a loop look like and how to adjust them for their own projects.

The GitHub repository anthropics/cwc-long-running-agents ships the same underlying primitives as `/goal`, written as short, readable hooks and a subagent. The stated purpose is to let developers see how each mechanism works and assemble a harness tuned to their project. The students can open each file, read it, and copy what fits. The repo's README does not ask them to choose a side in advance: it recommends trying both the in-product features and a custom harness to see which fits their workflow. It also warns that the files are example ingredients, not a turnkey harness.